A robotics startup uses Claude Fable 5.1 to lead a coding agent for its firmware repository. Helper agents now run in the background, and the tool that launches them returns at once. Sometimes, though, the lead's next step depends on a helper's answer. It can't patch a motor driver until the helper has located the faulty timing routine, and the harness offers no way to pause.

The missing piece is a wait tool. A Claude Fable 5.1 lead agent with non-blocking subagents (helpers that run without stopping the lead) should have a separate tool, distinct from the one that starts a subagent, that it can call to wait for a result. Starting and waiting are then two actions, and the lead picks when to wait. The launch tool keeps returning immediately, and finished results are passed back in a later `user` message.